The head of engineering at a travel booking startup is nervous about consolidating his agent system. He fears a cleanup will delete a specialist that was quietly doing useful work just to make the diagram smaller. The single-agent-loop skill in Anthropic's anthropics/single-agent-loop-kit repository is built to avoid that. Every change it makes is measured against the same eval, a fixed set of scored tasks, before and after. A subagent goes away only when the numbers say its replacement holds.

The skill does not treat a surviving subagent as a failure. In its words, "Keeping a subagent is a fine outcome. The goal is a system you have evidence for, not the smallest possible number of agents." If replacing his refunds specialist does not hold up on the eval, that specialist stays.